**Following and redirecting an agent as it opens a PR**

After asking an agent to prepare a GitHub pull request, you may want to watch its progress and change direction before the work is finished. Claude Managed Agents (beta) supports both: events can be streamed, and the agent can be steered while the pull request is being opened. The feature to reach for is the session event stream.